**Quick one: method name, arguments and return values for sending a file to Claude's Files API with the Go SDK?**

The method is `client.Files.Upload`. You pass it a context and an `anthropic.FileUploadParams` struct, and it hands back the file's metadata plus an error. It is easy to guess `New` or `Create`, but neither is the name of the upload method.

```go
meta, err := client.Files.Upload(ctx, anthropic.FileUploadParams{
    File: anthropic.File(f, "upload_me.txt", "text/plain"),
})
```

In this call, `f` is an open file and `meta.ID` is the identifier that later message requests reference. The Files API is out of beta, so no beta header is sent; that requires Claude API Go SDK 1.65.0 or later.